**Self-test: files and fields of an eval hill-climb**

Six true-or-false items follow on `/claude-api hillclimb`, the workflow that iteratively improves a Claude-powered app against a fixed eval.

**1. A team with results from an earlier eval must convert them to `.claude/hillclimb/<flow>/`.**
False. Their directory and layout stay, provided each run yields the full transcript, `model`, `usage` and grade dict per case, all taken from one and the same model call. The default layout serves fresh starts.

**2. In the default layout, file names are only a convention.**
False. The report generator reads the tree directly, so file names and field names are an exact contract.

**3. `narrative.md` and `metrics.md` do different jobs.**
True. Both sit at the top level beside `_state.json`, which carries loop state and report config. `narrative.md` is the model-authored running executive summary, rewritten each round. `metrics.md` is a free-text markdown rubric of metric meanings, which the full viewer renders.

**4. `_state.json` must declare `metrics`.**
False. The split ids `train_ids` and `test_ids` are the only required content. `metrics` and `perf_fields` override what the report infers from the data.

**5. With a `judge` metric listed first, a `float` metric second and no `binary` metric, the judge metric is the headline.**
True. The first `binary` metric leads when one exists, and `metrics[0]` leads otherwise, so the list should be ordered deliberately.

**6. `best` always goes to the round with the top headline score.**
False. It is picked against `goal`, which records the target, its direction and the metrics to hold:

```json
{"target": "pass", "direction": "higher", "hold": ["cost_usd"]}
```

`best.round` is 0-indexed, and 0 denotes the baseline.